**Q: Since Claude Managed Agents is in beta, I assume uploading my own skill needs a beta header too?**

The upload doesn't need one. Custom skills, the on-demand expertise you author yourself, are uploaded to a workspace through the Skills API with `POST /v1/skills`, either as a zip or as files, and the call returns a `skill_*` id. As of September 2026 the Skills API is out of beta, so `/v1/skills` itself takes no beta header.

The next step is different. Attaching skills to an agent is still a Managed Agents beta call, which uses the header `anthropic-beta: managed-agents-2026-04-01`. The SDK sets that header automatically.